**Q: Am I right that the claude-for-legal dpa-review skill marks it red when data goes abroad and the agreement has no transfer mechanism?**

Yes. The `dpa-review` skill in the privacy-legal plugin of Anthropic's claude-for-legal repository states the rule directly: "If a transfer mechanism is missing and there is an international transfer, that is a 🔴 — there is no lawful transfer mechanism." Both conditions have to hold. There must be an international data transfer, and the Data Processing Agreement (DPA) must lack a mechanism for it, such as Standard Contractual Clauses or the UK Addendum. The skill's review memo tallies issues under four markers (🟢, 🟡, 🟠 and 🔴), and this gap is counted as red.